**Manual URL paste fallback for MCP OAuth**

The manual URL paste fallback is a feature of MCP OAuth authentication in Claude Code, added in version 2.1.63. Authentication uses an automatic localhost redirect, and if that redirect doesn't work, the user can paste the callback URL to complete authentication. The paste step serves as a fallback for that failure case.